Creating a scheduled deployment, which runs an agent at set times, takes two steps on self-hosted Claude Managed Agents: point your client at your own server, then create the deployment the same way you would on the hosted service. Your server is stricter about inputs, however. Initial events may only be user messages, and resources may only be memory stores. As a result, neither a repository nor an uploaded file can be used by the scheduled deployment.